**Q: I wrote down the moves I used to scramble my cube. I'm assuming the cube-solver skill can work from those instead of photos. Correct?**

Correct. The `cube-solver` skill, part of the Cube Solver plugin in the Claude marketplace, lists the turns that mixed the cube as one of its starting points. Its description says to use it when someone has a mixed-up 3x3 puzzle cube, "the toy with six colors that turns," and wants to get it solved. Three kinds of input are named: photos of the cube's sides, the colors typed out, or the turns that mixed it. Your written record of the scramble is the third kind, so photos are only one of the options.